**Q: I assume Vapi built its Composer assistant because it couldn't attract signups. Is that the story?**

No, signups were strong. The weak spot for the voice agent platform was activation, meaning new users actually getting going. CEO and co-founder Jordan Dearsley said technical users who could read the API reference reached a prototype in a day or two. Of everyone else he said, "you were either in a support channel, a sales conversation, or you logged out." Activation depended on documentation, example code and Vapi's field engineering team. Vapi therefore set a concrete goal: get a non-technical user from signup to a working voice agent in under 30 minutes through natural language alone. Composer, its Claude-powered AI agent, was built to close that gap.